Context awareness tags are injected by the Claude API for Claude Sonnet 4.5 and Claude Haiku 4.5, the only models that track their remaining context window this way. The feature is automatic and has no setting to enable. In the system prompt of every request, the API states the total window:

```xml
<budget:token_budget>200000</budget:token_budget>
```

Developers never send this tag, or any other context awareness tag, themselves.